Access Transparency events, which record human access to covered content by Anthropic personnel, reach the Compliance API Activity Feed within 2 business days of the access. The feed is not a real-time alerting channel. SIEM (security information and event management) alerting and scheduled exports should be configured with a lookback window that matches the 2 business days.